**Question.** Skeptical security engineer here. Is Claude Enterprise's scanner for custom Skills worth enabling when we already audit each one by hand? What does it even detect?

**Answer.** Turn it on if it's available to your organization, and keep the hand audits. Skill content scanning, controlled by the **Plugin security scanning** setting, checks custom Agent Skills that members upload or edit in claude.ai or Claude Cowork after it's enabled. Each scan looks for signs of malicious behavior, including:

- hidden code execution
- transfer of your data to an outside service
- instructions that tamper with Claude's safeguards

Scanning complements the manual review checklist and doesn't replace it. Its coverage also has gaps that your audits fill: Skills uploaded through the Skills API (`/v1/skills`) and Skills that predate the setting aren't scanned.